**Auditing group membership in Claude Enterprise with the Admin API**

`GET /v1/organizations/rbac_groups/{rbac_group_id}/members` returns the members of one group in a Claude Enterprise (claude.ai) organization, and it is the core call in a membership audit with the Admin API. The audit begins by listing the groups and recording each one's `id`, `name`, and `role_ids`. For every group that carries sensitive roles, page through the members endpoint, passing the recorded `id` as `rbac_group_id`. Then compare the returned member emails with the roster held by your identity provider.

```
GET /v1/organizations/rbac_groups/{rbac_group_id}/members
```